**The List External Storage endpoint in the Claude API**

An organization retrieves its External Storage records from the Claude API with `GET /v1/organizations/external_storage`, an endpoint named List External Storage. Results are ordered with the newest record first. The endpoint belongs to the beta part of the Claude API, and Anthropic's example requests for it carry two headers: `anthropic-beta: efs-2026-10-01` and `anthropic-version: 2026-10-21`.

A successful response is an object with two fields. The `data` field is an array of `BetaExternalStorage` objects, one per External Storage. The `next_page` field holds either a string or null. An example 200 response looks like this:

```json
{
  "data": [
    {
      "id": "estrg_01SDCCSbTxrXDpWc1phhtcfK",
      "created_at": "2024-10-30T23:58:27.427722Z",
      "display_name": "display_name",
      "provider_config": {
        "account_id": "111122223333",
        "bucket_name": "acme-safety-retention",
        "region": "us-east-1",
        "type": "aws"
      },
      "setup_template_version": "2",
      "status": {
        "type": "pending_configuration"
      },
      "type": "external_storage",
      "updated_at": "2024-10-30T23:58:27.427722Z",
      "user_profile_id": "uprof_01SDCCSbTxrXDpWc1phhtcfK"
    }
  ],
  "next_page": "next_page"
}
```

Nine fields appear on the object in this example. Two are identifiers with distinct prefixes: `id` starts with `estrg_`, and `user_profile_id` starts with `uprof_`. Two are timestamps, `created_at` and `updated_at`. The top-level `type` is `"external_storage"`, while `status` is a nested object with a `type` of its own, here `"pending_configuration"`. The remaining fields are `display_name`, `setup_template_version` and `provider_config`.

The `provider_config` in the example describes AWS-backed storage. Its `type` is `"aws"`, and it names the `account_id` (`"111122223333"`), the `bucket_name` (`"acme-safety-retention"`) and the `region` (`"us-east-1"`).